**Fetching member requests for a connector from the command line**

To see the requests that current members of a Claude Enterprise organization made for one directory connector, send a GET request with three headers: the API version, the beta flag and a bearer token.

```bash
curl https://api.anthropic.com/v1/organizations/connector_requests/$DIRECTORY_CONNECTOR_ID \
    -H 'anthropic-version: 2026-10-21' \
    -H 'anthropic-beta: ce-connectors-2026-09-16' \
    -H "Authorization: Bearer $ANTHROPIC_API_KEY"
```

The variable in the URL is the connector's directory listing ID. Dropping the `anthropic-beta` line yields a `404`. This curl command calls Get Connector Request in the Claude API's Connectors API, which is in beta.